Connecting MCP servers to Claude Code does not, by default, put every full tool definition into the context window. What takes up context at first is limited to tool names and server instructions, and a tool's definition is loaded on demand when Claude uses that tool. Claude Code defers the definitions and retrieves them through tool search, while `/context` shows what is currently using space.